A property manager using Claude opens a web page to approve a repair quote, gets distracted, and continues in the chat without approving. The same prompt appears again, word for word, and she has no idea what went wrong. Chen, who wrote the remote Model Context Protocol (MCP) server, made it resend the request whenever the approval was missing.

The prompt is a link request in MCP elicitation (specification version 2026-07-28), which has the person open a URL in their browser during a tool call. When the person continues, Claude sends the tool call again. If the work on the page isn't complete, Chen's server should return a tool error, meaning a result with `isError: true`, that says what is missing, such as the quote's approval. Returning the same link request leaves the person with an identical request and no explanation.